**Q: How do I turn a Claude artifact into a desktop app?**

Open the artifact's menu in Claude Desktop and select **Install as app**. That menu item installs the artifact as a desktop app with its own icon and window, on either Mac or Windows. Anthropic announced the feature on November 24, 2026, as a beta that was rolling out. An organization's settings can affect access: on Enterprise plans installing is off until an Owner turns it on, some Team organizations start with it off, and organizations with HIPAA-ready configurations or hybrid deployments can't install artifacts as apps.